**If we switch on read-only mode for Claude Tag, will our Terraform pipeline get locked out too?**

No. Claude Tag read-only mode doesn't block the Anthropic Terraform provider, so applies still go through. The mode stops most of the changes that people would otherwise make outside Terraform, in claude.ai or Slack. It stops most rather than all of them, and the next apply still reverts any outside change to `enabled`, `instructions`, `model`, `environment_id` or `guest_policy` that isn't covered by `ignore_changes`.

An organization owner is the one who turns read-only mode on, so ask an owner if you aren't one. The Claude Tag API behind the provider's resources is in beta and available only to Claude Enterprise organizations.